Three times now, Amara has regenerated the sign-in token for her company's Windows meeting recorder. The token checks out as valid, but the app still reports that authentication timed out.

The token may not be the culprit. The zoom-meeting-sdk-windows skill, from the partner-built Zoom plugin in Anthropic's knowledge-work-plugins repository, notes that a missing Windows message loop shows up as an "authentication timeout" even with a valid JWT, the token used to authenticate. The Zoom Meeting SDK for Windows sends callbacks through the Windows message pump, so without that loop they are queued and never fire.

For this reason the skill routes two symptoms to one document: both "Authentication times out" and "Callbacks never fire" lead to its Windows Message Loop troubleshooting guide, `troubleshooting/windows-message-loop.md`. Amara should open that guide and check whether her app runs the loop before touching the JWT again.